**How to audit fallback coverage before launching a Claude API application**

Fallback retries a refused request on another Claude model. A refusal is a normal HTTP 200 response with `stop_reason` set to `refusal`, produced when a safety classifier declines the request. Because the status is 200, error handlers and automatic retries don't catch it. These four steps find the gaps.

1. **List every place that calls a model.** The main chat handler is only one path. Retry handlers, background workers, subagents, and model calls made inside your tools each need a fallback of their own.

2. **Check where each path gets its fallback setting.** Put the setting on the request. When it comes from a shared flag or a cached value, that value can drift, and a request then goes out uncovered without raising any error.

3. **Match the approach to the model.** There are three approaches: server-side fallback (beta), where the API retries inside one request; client-side fallback (beta), a single setting on the SDK client; and your own retry code. For paths that call Claude Haiku 5.5, rule out the first, since only client-side fallback and your own retry work on that model. Claude Haiku 5.5 refusals also come without fallback credit, the credit that your own retry would otherwise redeem to avoid paying for a second cache write.

4. **Mark the requests that send a schema.** With structured outputs or strict tool use, there are cases where a request is refused and no fallback attempt follows. Those paths must still check `stop_reason` before reading the content, discard partial output on a refusal, and show the explanation or a message of their own.